An online shop wants a help chat in which customers can follow up on a late parcel without the developer, Ines, stitching earlier messages together herself. Later the assistant should also look up orders with tools.

The Anthropic TypeScript SDK's message threads (beta) suit this, because the conversation is held on the server and each request sends only what is new. Ines creates the thread once with the model, token limit and system prompt, then awaits `thread.send()` for each customer turn:

```ts
const thread = client.beta.messages.thread({
  model: 'claude-sonnet-5-6',
  max_tokens: 1024,
  system: 'You are a support agent for Acme.',
});

const first = await thread.send({ role: 'user', content: "My order #4821 hasn't arrived." });
const second = await thread.send({ role: 'user', content: "It's been two weeks." });
```

When she adds the order lookup, `thread.toolRunner()` runs the tool loop over this same thread.